Where does the label go? A developer at a bicycle repair chain is preparing a bulk job that asks Claude for a maintenance checklist per bike model, and he can't see how to attach his own model code to a prompt.

With the Message Batches API on Claude Platform, one entry in the Anthropic Rust SDK comes from two builders. The first, `BatchCreateRequestParams::builder()`, describes the call itself: the model, the messages and `max_tokens`. The second, `BatchCreateRequest::builder()`, wraps those params together with a `custom_id`, the identifier he chooses for the request.

```rust
let id = "commuter-7";
let prompt = "Write a maintenance checklist for a seven-speed commuter bike";

let params = BatchCreateRequestParams::builder()
    .model("claude-opus-5-6")
    .messages([MessageParam::user(prompt)])
    .max_tokens(16000)
    .build();
let request = BatchCreateRequest::builder().custom_id(id).params(params).build();
```

His bike code therefore belongs in `custom_id` on the outer builder. Both types live in `anthropic::types::messages::batches`.